**One shared consumption pool across many surfaces**

An organization that wants its people to use Claude for conversation, coding, agentic work, and design, and also within Microsoft 365, Chrome, and Slack, gets all of these through Claude Enterprise. The surfaces include chat, Claude Code, Claude Cowork, and Claude Design. Billing is both per seat and based on usage. Consumption is pooled for the whole organization and shared by all of its users, which is why admins are responsible for keeping usage predictable and within budget.